**How to map the EFS Terraform outputs to roles during a review**

The seven-role Amazon S3 Terraform file for a customer-held Enterprise Frontier Safeguards (EFS) bucket on Claude Platform ends with eleven outputs. They make a convenient checklist for reviewing what the file creates.

**1. Start with the bucket and key.** `BucketName` identifies the bucket, `BucketRegion` gives the region of both bucket and key, and `KeyArn` is the KMS key that encrypts the bucket. `TemplateVersion` reports the file's version.

**2. Match five ARNs to the retained-data roles.** These are `IngestRoleArn`, `ReadRoleArn`, `MaintenanceRoleArn`, `MediaErasureRoleArn` and `VerifyRoleArn`, all drawn from `aws_iam_role.anthropic`.

**3. Match the last two to their own resource.** `TranscriptsRoleArn` and `ReviewRoleArn` come from `aws_iam_role.transcripts_and_review`:

```hcl
output "ReviewRoleArn" {
  description = "The review role."
  value       = aws_iam_role.transcripts_and_review["review"].arn
}
```

Expect the names `anthropic-efs-<role_digest>-transcripts` and `anthropic-efs-<role_digest>-review`. The resource depends on the bucket policy and on the five retained-data roles, so these two disappear when the five are destroyed.

**4. Read the policy behind each ARN.** `MediaErasureRoleArn` is a quick one. Its policy, `anthropic-media-erasure`, consists of `ListMediaVersions` (`s3:ListBucketVersions`) and `HardDeleteMediaVersions` (`s3:DeleteObjectVersion`). Confirm that both name only `media/*` and `safeguards-data/media/*`, and note that no statement gives this role access to the key in `KeyArn`.